**I'm new here and was told to make sure my Claude Desktop app is set up for HIPAA. What am I looking for? I'm on a Mac and don't see anything.**

Restart Claude Desktop first, then look for a "HIPAA configured" label in the title bar. On a Mac, you need to open the sidebar to see it.

Seeing the label confirms local coverage only. It doesn't confirm that your organization has applied the unified HIPAA configuration, the Enterprise plan setting that also includes several cloud features. That is confirmed separately, under Organization settings > Data and privacy. Keep protected health information (PHI) out of newly covered features until all the checks that apply have passed.